**Q: Our RIA is comparing Claude plans. I assumed Anthropic points firms like ours to Enterprise for Claude for Financial Advisors because of bigger usage allowances. Is that the reason?**

That isn't the reason Anthropic gives. In its announcement of Claude for Financial Advisors, originally published September 14, 2026, Anthropic recommends Enterprise plans for registered investment advisers (RIAs) because Enterprise includes the audit logs that support recordkeeping. The recommendation fits how Anthropic describes the product, a suite of connectors and workflow skills built for regulated professionals. According to Anthropic, workflow activities can be documented to assist firms in maintaining appropriate records and oversight processes, and the advisor's approval is required on critical tasks.